An event producer hosting a virtual awards night wants each speaker's name shown on screen, and confetti over the video when a winner is announced. Her front-end contractor asks how to paint on top of the video.

In the Layers API example of the Zoom plugin's in-meeting apps guide (anthropics/knowledge-work-plugins), the app draws on the video layer through an HTML canvas and its 2D context. A name label is a dark, semi-transparent rectangle made with `fillRect`, with white text placed by `fillText`. The example also suggests effects such as confetti, borders and icons, which overlay on top of the video; it leaves that function as a stub.

```javascript
const canvas = document.getElementById('layers-canvas');
const ctx = canvas.getContext('2d');

function drawNameLabel(participant, x, y) {
  ctx.fillStyle = 'rgba(0, 0, 0, 0.7)';
  ctx.fillRect(x, y - 25, 150, 25);
  ctx.fillStyle = 'white';
  ctx.font = '14px Arial';
  ctx.fillText(participant.name, x + 5, y - 8);
}
```